Revocation of a certificate authority (CA) makes requests fail immediately on any Claude Enterprise MCP tunnel install that still uses it. The failure lasts until an Owner adds the CA again or you replace it. When removing one install, leave two groups alone: each CA whose fingerprint you recorded for a remaining install or added Docker Compose host, and any new CA that one of them still has to move to. The Owner gets only the departing install's other fingerprints, to match and revoke under **Certificates**.